**Beyond the schema, are there size, encoding, or encryption requirements when uploading a Safety Case response?**

Yes, all three. In Enterprise Frontier Safeguards (beta), the response file that reports your findings on a Safety Case must be plain JSON of at most 256 kB. It can't have a byte order mark or contain the same key twice, and it must use your Case bucket's default encryption.

Windows PowerShell 5.1 is a known trap because it adds a byte order mark. That makes the file invalid, and Anthropic treats it as no response. You won't be told when a file is invalid, so check these points before uploading.